**Q: I've built multi-agent systems for a while and I'm skeptical of folding everything. What does single-agent-loop-kit accept as a real reason for a subagent to have its own context?**

The audit in Anthropic's single-agent-loop-kit accepts three reasons, and at least one must be true, shown with a number or a line of code.

The first is context: the subagent reads far more than the main agent needs afterwards. The second is parallel or independent work, where several fresh contexts explore separately for thoroughness, or one checks another's work without seeing how it was produced. The third is tool overload or conflict that skills cannot fix, meaning the main agent measurably picks the wrong tools with everything loaded, or the instructions truly contradict each other.